**My understanding is that I can't count on my scheduled tasks moving off Claude Sonnet 4.6 automatically, and that I should change the model myself before the cutoff. Correct?**

Yes. Anthropic warned in its November 24, 2026 changelog entry that some chats, tasks, and scheduled tasks using Claude Sonnet 4.6 would not switch models on their own. Its instruction was to pick Claude Sonnet 5.5 in each one before December 8, 2026, the day Sonnet 4.6 was set to leave the model selector in chat and Claude Cowork on Free, Pro, Max, and Ultra plans. Sonnet 4.6 chats would start moving to Sonnet 5.5 or your default model as you continue them from that date, but that doesn't cover everything, so make the selection item by item.